Making approval pauses the default for a whole toolset in Claude Managed Agents (beta) calls for no policy options in Java. You build an empty policy object, place it in the toolset's default config, and hand that config to `.defaultConfig(...)`:

```java
var toolset = BetaManagedAgentsAgentToolset20260401Params.builder()
    .defaultConfig(BetaManagedAgentsAgentToolsetDefaultConfigParams.builder()
        .permissionPolicy(BetaManagedAgentsAutoPolicy.builder().build())
        .build())
    .addConfig(BetaManagedAgentsWebFetchToolConfigParams.builder().enabled(false).build())
    .addConfig(BetaManagedAgentsWebSearchToolConfigParams.builder().enabled(false).build())
    .build();
```

That empty object is `BetaManagedAgentsAutoPolicy.builder().build()`, the `auto` policy (Java SDK 2.63.0+). Reply `deny` to pauses in runs nobody monitors, and never reply `allow` to every pause.